A list of three risks that omits customer concentration can be extended by telling Claude, "Add a fourth risk addressing customer concentration." A term that lacks a definition or varies across pages can be addressed with "Define this term and use it consistently throughout." Both requests are made inside Microsoft Word through Claude for Word, the add-in generally available to Pro, Max, Team, and Enterprise plans. Anthropic advises keeping human oversight whenever the document is client-facing.